Claude may tell you during Claude Science (beta) work that the current chat is unable to use the machine you connected, whether that is a server, a lab machine, or a cluster. The fix is to leave that conversation and begin a fresh one in a web browser, on claude.ai.